Daniel's scheduling app for dental clinics has just completed an OAuth sign-in with a calendar provider. He now holds an access token and wants it sent to the provider's MCP (Model Context Protocol) server.

This calls for a vault credential of type `mcp_oauth`, created through the Claude API's beta endpoint `POST /v1/vaults/{vault_id}/credentials`. Besides `type`, the `auth` object needs two fields. `access_token` is the OAuth access token sent to the MCP server; it must be 1 to 8192 characters long and contain no control characters. `mcp_server_url` is the URL of the MCP server that the credential authenticates against, 1 to 2047 characters long.

```json
{
  "auth": {
    "type": "mcp_oauth",
    "access_token": "ACCESS_TOKEN",
    "mcp_server_url": "https://calendar.example.com/mcp"
  }
}
```

A newline is a control character, so Daniel trims any trailing line break from a token that he reads from a file.